`PROJECT_NAME` selects which project-specific prompt files the agent loads in Anthropic's archived Long-Horizon Coding Agent Demo. From `prompts/{PROJECT_NAME}/`, the file `BUILD_PLAN.md` is loaded as the build plan, `EXAMPLE_TEST.txt` as test guidance, and `DEBUGGING_GUIDE.md` as debugging context. Two shared files do not depend on the variable: `prompts/system_prompt.txt` and the top-level `prompts/DEBUGGING_GUIDE.md` are always loaded, whichever project is chosen.